`sessions.update()` in Claude Managed Agents (beta) modifies a session that already exists. Within the agent configuration it can change `agent.tools` and `agent.mcp_servers`. That covers permission policies as well as the per-tool web settings, such as `allowed_domains` and `blocked_domains`. A revised domain list applies to the rest of the session. The session has to be `idle` at the time, and each array is a full replacement. In Python, with the complete new arrays held in variables:

```python
client.beta.sessions.update(
    session.id,
    agent={"tools": tools, "mcp_servers": mcp_servers},
)
```